# Who does what: developer and SDK in Anthropic's browser use and computer use classes

Anthropic's Claude changelog announced on October 7, 2026 that the Python and TypeScript SDKs had begun running the tool loop for browser and computer use. The feature is in beta and is listed for API accounts. It splits the work between two parties, and the table sets their roles side by side.

| Area | The developer | The SDK |
|---|---|---|
| Class | Subclasses the beta browser use or computer use class | Provides that class |
| Automation | Adds one method per tool, driving their own browser or desktop automation | Runs the tool loop |
| Browser policies | Sets the URL and file policies | Applies those policies |
| Approval | Writes the approval callback | Calls that callback |

Two terms in the table need a definition. The tool loop is the repeating cycle in which tool calls get carried out. An approval callback is a function written by the developer that the SDK invokes.

The developer's column holds the pieces tied to a particular environment. The browser or desktop automation belongs to the developer, and the per-tool methods in the subclass are what drive it. Anthropic's changelog puts the developer's share in one sentence: "You write only the part that's specific to your setup."

The policy row has a narrower scope than the others. The changelog describes the URL and file policies as ones the developer sets for the browser.